The Small Business plugin for Claude requires one of five plans: Pro, Max, Ultra, Team or Enterprise. It can be added in either of two places, Claude on the web or the Claude desktop app. The plugin is a bundle of skills, each a set of instructions for a specific task, together with the connectors those skills read from, and all of its skills become available once it has been added.